`_request_id` is a property on the object returned by most Anthropic TypeScript SDK methods, including `client.messages.create()`. The SDK fills it from the `request-id` header of the Claude API's response, giving a value such as `req_018EeWyXxfu5pfWkrYcMdjWG`. Include this ID whenever you report a request to Anthropic.

```typescript
const message = await client.messages.create({
  max_tokens: 1024,
  messages: [{ role: "user", content: "Hello, Claude" }],
  model: "claude-opus-5-6"
});
console.log(message._request_id); // req_018EeWyXxfu5pfWkrYcMdjWG
```